A cardiology researcher is planning a trial whose main outcome is the mean drop in systolic blood pressure, and she needs to know how many people to enroll. A mean change is a continuous endpoint. Step 4 (Protocol Operations and Statistics) of the clinical-trial-protocol skill, in Anthropic's anthropics/healthcare GitHub repository, has Claude ask for the expected effect size (the mean difference between groups) and standard deviation, then run a bundled script:

```bash
python scripts/sample_size_calculator.py \
  --type continuous \
  --effect-size 5 \
  --std-dev 15 \
  --alpha 0.05 \
  --power 0.80 \
  --dropout 0.15 \
  --design superiority \
  --output waypoints/02_sample_size_calculation.json
```

Here she expects a 5 mmHg difference with a standard deviation of 15 mmHg. The `--design` flag takes `superiority` or `noninferiority`. The results land in `waypoints/02_sample_size_calculation.json`. The skill's protocols are preliminary and do not substitute for professional biostatistician review.